On Monday, the setup script at a library catalog vendor worked. On Friday, the unchanged Ruby code gets a 401 error on its first call, and the developer starts searching the commit history for a cause. The token in `ANTHROPIC_AUTH_TOKEN` is the one she pasted in on Monday.

Her script uses the Admin API to manage customer-owned storage in Enterprise Frontier Safeguards (EFS, in beta), which stores a workspace's Sealed Safety Data in an Amazon S3 bucket in the vendor's own AWS account. The `org:admin` access token that these requests use is short-lived. A 401 response is the signal to get a new token, so she should obtain one, set `ANTHROPIC_AUTH_TOKEN` to it, and run the script again. The replacement also needs the `org:admin` scope and must belong to an account with the admin role.